On his first week carrying the pager, a junior developer asked what order to check things in when an automated build misbehaves.

One model is INC-2009, a fictional test fixture in Anthropic's oncall-kit repository, where the invented responder Dan Kovac triages a continuous integration (CI) incident. He first guesses runner capacity and rules it out with a metric, because `runner.available` is flat. Next he scopes the problem by comparing the failure rate by pipeline for 6h against yesterday:

```
sum(ci.test.failures) by (pipeline)
```

He then checks the timeline, using the releases feed and merges to `ci/` paths in the last 2h. After that he pulls one full failure log from the log store and reads it rather than just the summary. He names the root cause, a skip-filter over-match, and asks Jordan Lee to revert. At +18m, with metrics back to baseline, he resolves the incident.